A manufacturer runs one MCP server per factory line, and a script generates a tunnel entry for each. After the latest batch of lines is added, employees report that every tunneled connector in claude.ai has stopped working, including ones that ran fine for months.

The route count is worth checking first. In a Claude Enterprise MCP tunnel, a route maps a name to an internal server, and the limit is 100. With more than 100 routes, the tunnel client can't connect, and none of its routes work. The failure covers old routes as well as the newest ones, which matches the symptom.

The engineer counts the entries under `gateway.config.routes` in the Helm chart values and finds 103. She removes routes until no more than 100 remain, applies the change to the running tunnel stack, and makes the script check the total.